**Q: My agent needs to clone a private GitHub repository. How does the Anthropic Terraform provider take the credential, and will it end up in my state file?**

Set `resources.github_repository.authorization_token_wo` on the `anthropic_beta_deployment` resource. This string holds the GitHub authorization token used to clone the repository. Private repositories require it, while for public ones it is optional. The argument is marked sensitive and write-only, and write-only arguments are never stored in Terraform state or shown in plan output. Setting one needs Terraform 1.11 or later. To send a new token afterwards, also change its companion, `authorization_token_wo_version`.

```terraform
github_repository = {
  url                            = var.repository_url
  authorization_token_wo         = var.github_token
  authorization_token_wo_version = 1
}
```